**`tool_use_id`, `result` and `deny_message`**

`tool_use_id`, `result` and `deny_message` are the fields of a `user.tool_confirmation` event in Claude Managed Agents (beta). You send this event for each tool call whose `evaluated_permission` is `"ask"`.

- `tool_use_id` holds the ID of the tool-use event you are answering.
- `result` is either `"allow"` or `"deny"`.
- `deny_message` explains a denial.

One `events` request can carry several confirmations. Field names vary by SDK: the ID field is `toolUseId` in Java, `toolUseID` in PHP, and `ToolUseID` in C# and Go.